Feedback loops, as recommended in Anthropic's Enterprise AI Transformation Guide, capture qualitative insights alongside quantitative metrics. The guide advises surveying users quarterly about what is working, what is frustrating, and what capabilities they wish existed. It says that the answers reveal where to double down on successful patterns and which approaches need course correction before they scale into enterprise-wide problems.